The event and state handling step of the Zoom plugin's Meeting SDK Web Client View runbook, in Anthropic's knowledge-work-plugins repository, has three checks. Meeting and session state changes should be correlated with participant identity and role. Reconnect and waiting-room transitions should be handled explicitly. Callback, promise and event handlers should be kept idempotent, meaning a repeated run has no additional effect, so that duplicate actions are avoided.